Browser developer tools have confirmed what Kwame suspected: trace exports from the Claude add-in for PowerPoint never reach his receiver on the company's private network. He would rather not move the whole monitoring stack, and he does not want an address that anyone can post to.

With a custom OpenTelemetry collector for Claude for M365 (the Claude add-ins for Excel, PowerPoint, Word, and Outlook, on Claude Enterprise or a direct-provider deployment), browsers can refuse requests to private IP ranges such as `10.0.0.0/8`, because the add-in is served from the public internet. The fix is to put the collector, or a relay that passes data to it, at a public IP address.

That address can stay protected. A firewall can still limit who reaches it, and it should require the authentication header that Kwame sets with `otlp_headers`, written in `key1=value1,key2=value2` format.